Forty vineyards subscribe to a harvest-planning service, and its developer is about to define forty nearly identical agents so that each estate's notes stay apart. Each estate also wants one season's picking notes retired after the harvest while soil history stays.

One agent configuration is enough in Claude Managed Agents. Give every estate its own memory store (beta), a collection of text documents that persists across sessions, and pass that store's ID in `resources` when creating the estate's session. The same mapping works for one store per end user, team or project.

Separate stores also suit different lifecycles. Soil history sits in a store that outlives any single session, and the season's notes sit in a second store archived on its own schedule. A session supports up to 8 stores, all attached at creation, each `read_write` unless `access` is set to `read_only`.